**The Claude Tag session sandbox**

The session sandbox is the isolated working environment in which Claude Tag carries out a Slack channel task. One sandbox is built per thread. A task begins in the Slack workspace when a user tags Claude or a scheduled task starts. Inside the sandbox Claude reads files, writes documents, and runs code. The result then posts back to the thread as Claude.